An advisor reviewing a household's estate plan needs the gravest mismatches between plan and accounts to appear before the minor ones. Ranking by consequence meets that need: each mismatch becomes a flag assigned to one of three tiers, High, Medium or Low. This ranked flag list comes from the estate-and-tax-brief skill in Anthropic's Claude for Financial Advisors plugin, whose instructions say of the list, "this is the point of the brief."